**Stale folder blocking a memory mount: can I just delete it?**

*After a hard kill, my self-hosted Claude Managed Agents worker logs `something already exists at the memory store's path`. I'd like to clear it, but will the agent's notes survive?*

Deleting the directory named in the log is the fix, and it has a cost: any edits in it that hadn't yet synced to the memory store are lost. The directory is a leftover from the worker that was killed, and it now occupies the path where the new worker wants to mount the store.

To stop a container early in future, send a signal that the entrypoint turns into cancellation instead of killing it, so the worker's final upload of memory changes still runs.